**Winding down a project that ran on Claude Managed Agents, and there's a vault left over. What are my options for retiring it through the API?**

You have two, and they are distinct operations with their own endpoints:

```
DELETE /v1/vaults/{vault_id}            DeleteVault
POST   /v1/vaults/{vault_id}/archive    ArchiveVault
```

DeleteVault uses the `DELETE` method on the vault's own path. ArchiveVault is a `POST` to an `/archive` sub-path. Both act on the vault itself, meaning the container of credentials that Anthropic manages on your behalf; a single credential inside it has its own delete and archive endpoints. The Go SDK names the vault calls `client.Beta.Vaults.Delete` and `client.Beta.Vaults.Archive`. Direct HTTP calls must carry `anthropic-beta: managed-agents-2026-04-01`, since Managed Agents is in beta.